Showing a percentage for a running Model Context Protocol (MCP) tool means computing `(progress / total) * 100`, which works only when a total is available. A Python MCP SDK client may receive `None` for `total`, and in that case it displays just the `progress` number. This logic lives in the progress callback, an async function that also accepts an optional `message` string.

```python
async def print_progress_callback(
    progress: float, total: float | None, message: str | None
):
    if total is not None:
        percentage = (progress / total) * 100
        print(f"Progress: {progress}/{total} ({percentage:.1f}%)")
    else:
        print(f"Progress: {progress}")
```